**Q: One of our regular users is the primary owner of her own separate Claude organization. Does that make her off-limits for a forced sign-out in ours?**

She can be signed out. For the beta Claude Enterprise Admin API request `POST /v1/organizations/users/{user_id}/sign_out`, only the role she holds in your organization matters.

An Enterprise Admin API key with the `write:members` scope reaches everyone except your own organization's primary owner. That covers:

- owners
- members with the `membership_admin` role
- members whose custom roles include the permission to manage owners

Without a key, owners and the primary owner can do the same through **Sign out everywhere** on the Members page of claude.ai organization settings. An owner can't use that action on their own account.